Wedding seating suggestions come from a Python service on App Engine, and its author wants the Anthropic client to sign in through the attached Google service account.

Workload Identity Federation (WIF) does this in the Python SDK through `WorkloadIdentityCredentials`. It takes a function that fetches a Google identity token for the audience `https://api.anthropic.com`, plus the IDs of the federation rule, organization, Anthropic service account and workspace.

```python
import os
import anthropic
import google.auth.transport.requests
import google.oauth2.id_token
from anthropic import WorkloadIdentityCredentials

def fetch_google_identity_token() -> str:
    request = google.auth.transport.requests.Request()
    return google.oauth2.id_token.fetch_id_token(request, "https://api.anthropic.com")

client = anthropic.Anthropic(
    credentials=WorkloadIdentityCredentials(
        identity_token_provider=fetch_google_identity_token,
        federation_rule_id=os.environ["ANTHROPIC_FEDERATION_RULE_ID"],
        organization_id=os.environ["ANTHROPIC_ORGANIZATION_ID"],
        service_account_id=os.environ["ANTHROPIC_SERVICE_ACCOUNT_ID"],
        workspace_id=os.environ.get("ANTHROPIC_WORKSPACE_ID"),
    ),
)

message = client.messages.create(
    model="claude-opus-5-6",
    max_tokens=1024,
    messages=[{"role": "user", "content": "Seat twelve guests at two tables"}],
)
```

Pass the function itself, uncalled, so the SDK can invoke it again and repeat the token exchange before expiry. The Google service account must be user-managed, not the Compute Engine default.